Setup hours and run minutes per operation, each as a low, expected and high figure with its basis labelled, are what a quote needs once the design is confirmed. They come from a feature path in every case, and from a CAM path too when Fusion Manufacturing and the plant's cutting data are available, with geometry used to verify every toolpath. Anthropic's Claude for Manufacturing plugin produces them through `quote-build` and its `reference/hours-ladder.md`, at step 9 of the `rfq-to-quote` skill, known as the hours step.